A ski resort's trail-report bot runs a lookup on the resort's own snow sensors whenever the agent asks, then sends the readings back. Its developer writes a debug line for each event that enters the waiting state and notices that the sensor readings never trigger it, although staff messages do.

Nothing is broken. In Claude Managed Agents, the `processed_at` timestamp on a stream event marks when processing finished, and a `user.message` carries `null` there while it is queued. Three client-sent event types have no such queued phase: `user.tool_result`, `user.custom_tool_result` and `user.define_outcome`. The server processes these on receipt and echoes them back with `processed_at` already populated.

The bot should expect its tool results to arrive on the stream in processed form from the start, and should log them at that point.